Marta is planning a kitchen renovation with Claude and has added a hardware store's connector. For twenty minutes Claude looks up tiles without asking who she is. Then she asks about last month's order, a card appears in the chat, and she worries that logging in will wipe out the conversation.

The store's MCP server uses lazy authentication, which defers sign-in until a tool needs the user's account. Claude calls public tools with no prompt. When it calls a protected tool and the server refuses, an inline **Connect** card shows up in the conversation. Marta clicks **Connect** and signs in to the store's service in a popup. Claude then retries the same tool call automatically with the new token, and the turn continues with no context lost. She doesn't have to repeat her question.